Priya shares a lab workstation with four other graduate students, and they have started to complain that the machine is short on memory. She finished three Claude Code jobs there last week, each through an SSH session in Claude Desktop, which runs Claude Code on a remote machine while she works on her laptop. Her first thought was to log in and hunt for processes by hand.

A finished SSH session can still use memory on the remote machine, and the way to free it is to archive the session. Priya has to do this while Claude Desktop is connected to the workstation. She should archive only finished sessions, because archiving while Desktop is connected stops a running task. To avoid repeating the cleanup, she can turn on the **Archive inactive sessions** setting, and Desktop then archives old sessions for her.